Encrypted code execution results have no readable stdout, although `Content.Stderr` and `Content.ReturnCode` remain available. In the Anthropic Go SDK this applies to a block type that can arrive in place of `BashCodeExecutionToolResultBlock` when another tool in the request names code execution in its `AllowedCallers`, the default for `web_search_20260209` and later. That block is `CodeExecutionToolResultBlock`, and its unencrypted results also carry `Content.Stdout`.

```go
if b, ok := block.AsAny().(anthropic.CodeExecutionToolResultBlock); ok {
    if b.Content.Type == "encrypted_code_execution_result" {
        fmt.Println("exit:", b.Content.ReturnCode, "stderr:", b.Content.Stderr)
    } else if b.Content.Type == "code_execution_result" {
        fmt.Println("stdout:", b.Content.Stdout)
    }
}
```